**How to Set Up Workspaces for Separate Claude Environments**

Workspaces are a feature of the Anthropic API Console for managing several Claude deployments at once. When they launched on September 10, 2024, Anthropic made them available to all Anthropic API users in the Console. The steps below show one way to put them to use, taking a team with development, staging and production environments as the example.

1. **Create a Workspace.** The starting point is to create a Workspace in the Console together with a workspace-scoped API key. Anthropic's Help Center has detailed guides.

2. **Decide how to group resources.** A Workspace collects API keys, usage data and settings into a logical group. The groups can follow projects or environments, so this team could make one for development, one for staging and one for production.

3. **Set a spend limit.** Spend limits are monthly and are applied per workspace. This gives the team fine-grained control over what its API usage costs.

4. **Adjust rate limits.** Each workspace can have its rate limits changed independently of the others, which helps manage the load across deployments. One condition applies: the adjusted limits have to stay within the overall rate limits of the organization.

5. **Assign permissions.** User permissions can be granted at the level of the workspace. Anthropic presents this as a way to streamline access control and says that it improves account security.